Two tickets sit open at a stationery wholesaler, each waiting on the other. One says "register our storage in the Claude Console," and the other says "ask why the inventory assistant still shows nothing switched on." The assistant is a vendor's product built on Claude, and the wholesaler has been approved and has accepted Anthropic's terms.

The first ticket should be closed without action. For Enterprise Frontier Safeguards (EFS, in beta) on requests that go through a vendor's product, the company doesn't add cloud resources in the Claude Console. The wholesaler holds its own bucket and key, and asks the vendor how to set them up. The vendor then connects both and turns on EFS in its product. So the second ticket goes to the vendor, with the bucket and key question attached. These requests get EFS only if the vendor supports it.